**How to roll out Opus 5.6 or Sonnet 5.6 on a Claude apps gateway**

Upgrading the gateway is not enough for these two models. When the `models` block in `gateway.yaml` lists no Opus and `auto_include_builtin_models` is on, developers can move to newer versions as you upgrade the gateway, but Opus 5.6 and Sonnet 5.6 must be listed explicitly even with that setting on.

1. Run Claude Code v2.1.354 or later on the gateway server.
2. Add the model to `models` by its built-in ID, ahead of any older Opus or Sonnet entries.
3. If an upstream's own model list or a policy's `availableModels` list excludes the model, add it there.

```yaml
models:
  - id: claude-opus-5-6
    upstream_model:
      bedrock: us.anthropic.claude-opus-5-6
  - id: claude-opus-4-8
    upstream_model:
      bedrock: us.anthropic.claude-opus-4-8
```

The `upstream_model` map gives the model's ID on each upstream, meaning each configured provider. Its `bedrock` key works only if an upstream has that `name`, which by default is the provider name. An unmatched key stops the gateway from booting, so include only the providers you use. A Bedrock value can also be an inference-profile ARN, and you can add a `label` and an optional `description` to each entry.

Until the model is listed, requests for it return a 400 error saying the model `is not in the operator's model allowlist`.

Listing the model can change what developers start on. From Claude Code v2.1.352, developers who sign in through `/login` default to the newest Opus the gateway offers, and the `sonnet` alias uses the newest Sonnet. Earlier versions start on Opus 4.7. Before developers update Claude Code, confirm that your policies and provider account allow those newest models, or pin other versions. Otherwise requests can fail.